PDF is the document type to pick in the Claude API citations feature when the file is a PDF that contains text. On receiving one, the API extracts the text and divides it into sentences, the same chunking that plain text gets. The citation format differs: a PDF citation reports page numbers, which are 1-indexed, whereas plain text citations report 0-indexed character positions. A scanned PDF with no extractable text can't be cited.